`CodeExecutionToolResultErrorCode` is a type in the Claude Messages API that lists the error codes for a code execution tool result. It has four possible string values, shown below. The separate `BashCodeExecutionToolResultErrorCode` type includes these same four and adds a fifth, `"output_file_too_large"`, which `CodeExecutionToolResultErrorCode` does not have.

```text
"invalid_tool_input"
"unavailable"
"too_many_requests"
"execution_time_exceeded"
```